**Who resends the request when redemption is briefly down?**

When Claude Platform can't check a credit token for the moment, the same request has to be sent again with that token inside the 5 minutes. A developer calling through the SDK gets this retry done for them, because the failure comes back as a 529 `overloaded_error`, a status that the SDK retries. In the fallback credit beta (`fallback-credit-2026-07-01`), the error covered this way is `fallback_credit_token: redemption temporarily unavailable`.